**`jq` decoding of `$JWT`**

`jq` handles the first manual troubleshooting step for Workload Identity Federation on Claude Platform. With the assertion (the identity provider's JWT that you sent) stored in `$JWT`, run:

```bash
jq -rR 'split(".")[1] | gsub("-";"+") | gsub("_";"/") | @base64d | fromjson' <<< "$JWT"
```

The output is the token's decoded claims as JSON. Compare each one with the configuration of the registered issuer and the federation rule.